**Briefing: AutoBuilder, AutoFix and delivery figures at etoro**

**Context.** etoro offers trading, investing, wealth management and neo-banking through one account. In 2026 the company rebuilt its mobile app on a React Native stack, with most of the new code written with Claude Opus 4.8. Anthropic's case study on etoro says that AI now sits at the center of how fixes reach traders, and it names two systems.

**AutoBuilder.** This system covers feature work. It starts from a Jira ticket and takes it to a shipped feature.

**AutoFix.** This system covers defects in the new mobile app. It picks up bugs there and resolves them unattended.

**Speed of repair.** etoro reports that bug fixing is 19 times faster, taking 2.5 hours where it took 48. By the company's account, the fixes that are requested most arrive on users' phones in one to five days. The two figures measure different things: the first is the time spent fixing a bug, and the second is the time for the most requested fixes to reach a user's device.

**Volume of delivery.** At the time of the case study, etoro had delivered more than 450 features and 6,000 major code changes since February.

**Controls.** The case study also describes how code is checked at etoro. Code merges through human review, and automated code review checks each pull request for gaps against the spec.